An operator at a crossword publisher spends part of each day clicking "reject." The clue-editing agent has one tool that it should never use, and the team's workaround was to require approval for it and then refuse every request.

A permission policy is the wrong mechanism for this in Claude Managed Agents (beta). A policy controls when an enabled tool runs: `always_ask` waits for approval, `always_allow` runs without a check, and `auto` leaves the choice to allow, deny, or ask to the server. None of the three takes the tool away, so under `always_ask` the requests can keep arriving.

To remove a tool from the agent entirely, disable it. Permission policies are then left for the tools that the clue editor does need, where the open question is how much oversight each call gets.